An engineer who prefers API calls to the Claude Console can connect the bucket and create the EFS workspace programmatically while preparing a company to offer Enterprise Frontier Safeguards (EFS) on Claude Platform. Picking the right credential comes first: it is the one from "Authenticate your requests", not the one for onboarding calls. With it, the engineer completes setup steps 3 and 4 by working through the Admin API steps for customer-owned storage.